**Fields removed from beta user profiles in Anthropic Ruby SDK 2.18.0**

`trust_grants` (together with its type), `external_id` and `external_user_onboarded_at` were removed from the beta user profiles resource in Anthropic Ruby SDK 2.18.0, released 2026-12-07. Code that read those fields has to move to their replacements:

| Removed | Use instead |
|---|---|
| `trust_grants` | `programs` |
| `external_id` | `external_user_details.reference_id` |
| `external_user_onboarded_at` | `external_user_details.onboarded_at` |